A paying Claude subscriber who prefers Fable 5.1 or Fable 5 still benefits from the extra usage that starts on November 9, 2026, because the promotion applies to all Fable models, Fable 5.2 included. The extra usage is time-limited, goes only to eligible paid plans, and comes in two forms: a week of Fable models included in the plan, and resets that restore usage spent on Fable models. Anthropic starts both on the launch date of its new model, and together they are called the Claude Fable 5.2 launch offers.